Austin Lau, a growth marketer at Anthropic, had never written a line of code before Claude Code. When Claude Code first launched, he had to Google how to open a terminal on his computer, and he recalled thinking, "I have zero idea what this product is for." The use case for a marketer was not yet obvious to him. He got started after an Anthropic colleague posted a guide in the company's Slack workspace on installing Claude Code as a non-technical employee, and he decided to follow it.